**Q: Our support team has a policy handbook and marketing has brand rules. Do those belong anywhere in a Claude chatbot's prompt?**

The important parts do. Anthropic recommends that a customer support prompt for Claude include instructions on the dos and don'ts of dealing with customers, and brand guardrails or support policies are suggested places to draw them from. In the Acme Insurance example, a Python chatbot on the Claude API, they form a numbered list in a dedicated constant. Its opening looks like this:

```python
ADDITIONAL_GUARDRAILS = """Please adhere to the following guardrails:
1. Only provide information about insurance types listed in our offerings.
2. If asked about an insurance type we don't offer, politely state
that we don't provide that service.
...
"""
```

That string is later combined with the product information and sample conversations into a single prompt.